Each JWT that Claude Tag uses to get an access token for a Bundle credential is valid for 300 seconds unless another lifetime between 1 and 3,600 seconds is set. The `sub` and `scope` claims are optional, and a null value leaves the claim out. These settings are `jwt_lifetime_seconds`, `subject` and `scope` in the `oauth2_jwt_bearer` auth type of the Claude API's beta Create Bundle Credential endpoint. For the maximum lifetime and a `sub` claim, `auth` includes:

```json
"jwt_lifetime_seconds": 3600,
"subject": "svc-account"
```